# Stages of a new chart deck under Anthropic's pptx skill

The pptx skill in Anthropic's anthropics/skills repository has Claude create new PowerPoint decks by writing a script for pptxgenjs, an npm library. This sequence arranges several of the skill's rules by the stage of work where they apply.

**Stage 1: choosing colors.** The palette should reflect the specific topic, so blue is not an automatic choice. A deck with no specified background uses the user's brand palette or white, `FFFFFF`. The skill names `F5F5DC`, `FAF0E6`, `FAEBD7` and `FFF8E1` as examples of the cream and beige defaults to avoid.

**Stage 2: placing titles and shapes.** Every content slide with a top title repeats the same position, font, size and alignment, although another slide type such as a section divider can differ. When a line or shape has to align with a text edge, the text box's padding must be handled, either by setting `margin: 0` on the text box or by offsetting the shape.

**Stage 3: styling charts.** The color, font and size of axis and data labels carry over from one chart to the next. The skill permits a change only when a chart needs one, for instance for a second axis, a highlighted series or a label placed on a dark bar.

**Stage 4: validating the file.**

```bash
python scripts/office/validate.py output.pptx
```

This step matters for charts in particular. The skill reports that pptxgenjs emits chart XML which PowerPoint will not open, while python-pptx opens the deck, LibreOffice renders it and the XSD (the XML schema) passes it.

**Stage 5: rebuilding.** Each validator failure names its fix. The correction is made in the generator, and the deck is then built again.